**`respond_by` is null on a Safety Notice. Bad data?**

No, `null` means that the Safety Notice has no deadline. In Claude Platform's Safety Cases API (beta, part of the Compliance API), a Safety Notice is a message from Anthropic, and one with a deadline has these fields (`message` shortened here):

```json
{
  "type": "compliance_review_notice",
  "id": "rvn_01Jt5Yw2MnQx8VbK4zRcHd6F",
  "organization_id": "abcdef01-2345-6789-abcd-ef0123456789",
  "case_ids": ["rvc_01Hq3Zt8KpWv5NcR2yLbXs7D"],
  "kind": { "type": "response_requested" },
  "created_at": "2026-11-27T18:00:00Z",
  "message": "Anthropic has found no valid response to the Case in case_ids. ...",
  "respond_by": "2026-11-30T18:42:07Z"
}
```

If you also parse Safety Notice files, expect the same fields with three differences: `type` and `organization_id` are absent, and `schema_version` is added. Make `respond_by` nullable in your data model.